A build engineer, Hyun-woo Yilmaz, has Read and Edit deny rules in his Claude Code permissions. After an update he notices that timing his build with `time -p make build` gets refused outright, where he expected to be asked and to approve it.

The refusal came from a change in Claude Code 2.1.268, which checked Read and Edit deny rules on Bash lines that the permission checker can't analyze, such as those using `eval` or `env -C`. Claude Code 2.1.273 reverted that change, so commands like this one went back to prompting instead of being denied:

```bash
time -p make build
```

Moving to 2.1.273 gave Hyun-woo his prompt back, and he could approve the timed build when Claude Code asked.